**Q: In my Zoom Video SDK web app, people switch their cameras on and off all through a call. How do I find out when that happens so I can add or remove their tile?**

Listen for `peer-video-state-change`. This Zoom Video SDK event fires when another participant's video turns on or off, and its payload carries `action` and `userId`. The Video SDK skill in the partner-built Zoom plugin (anthropics/knowledge-work-plugins) handles it this way: when `action` is `'Start'`, attach that user's video at `VideoQuality.Video_360P` and append the returned element; for any other action, detach it. In the code, `client` is the SDK client and `stream` is its media stream.

```javascript
client.on('peer-video-state-change', async (payload) => {
  const { action, userId } = payload;
  if (action === 'Start') {
    const el = await stream.attachVideo(userId, VideoQuality.Video_360P);
    container.appendChild(el);
  } else {
    await stream.detachVideo(userId);
  }
});
```